Bootstrap Mode is the part of the data-context-extractor skill, in Anthropic's Data Analyst plugin (anthropics/knowledge-work-plugins), that creates a new data context skill for a user's warehouse. It proceeds through four phases in order. Phase 1 is Database Connection & Discovery, Phase 2 is Core Questions, Phase 3 is Generate the Skill, and Phase 4 is Package and Deliver.